**Experienced Claude Code user here. Anything in the webinar series beyond setup?**

Anthropic's Claude Code webinar series lists three topics that go past setup. One is how to parallelize Claude, which Anthropic says brings major productivity gains. Another is how to embed Claude Code across the software development lifecycle (SDLC), with coverage running from feature research to CI/CD (continuous integration and continuous delivery or deployment). The third is how to use the latest features Anthropic has shipped in the same way the Claude Code team uses them.